An alert fires several times a day at a company that makes a beekeeping advice app. Its monitoring treats any Claude API reasoning entry with no visible words as a corrupted response and retries the call. The developer asked for summaries, so blank entries look like a bug.

They're normal. A thinking block has a `thinking` field for readable text and a `signature` field holding the full thinking in encrypted form. The `thinking` field can be an empty string with any value of the `display` setting, including `"summarized"`, and not only with `"omitted"`. What makes the block valid is its signature:

```json
{"type":"thinking","thinking":"","signature":"EqQBCgIYAhIM1gbcDa9GJwZA2b..."}
```

The health check should test whether `signature` is present and stop retrying on empty text. The app should store such a block and send it back unchanged with the rest of the assistant message.